**I built an inventory of live content by subtracting delete events from create events in the Compliance API Activity Feed. Any holes in that?**

One hole is retention. When your organization's retention policy deletes a chat, project, or published artifact, the Activity Feed records no `claude_chat_deleted`, `claude_project_deleted`, or `claude_published_artifact_deleted` activity. A chat that appeared as `claude_chat_created` and was later removed by the policy has no matching delete event, so your inventory would keep listing it as live. A missing `*_deleted` activity does not mean the content still exists. What the feed does record is an admin's change to the policy itself, as a `data_retention_periods` update in `claude_organization_settings_updated`.